An account manager at a packaging supplier has a call with a client tomorrow. What she needs to remember is scattered: notes from the last meeting, an email thread, a calendar entry, and the names of the people who attended. She already works in Claude and would like that material available there.

The Circleback connector fits this need. A connector is a listing in the Claude marketplace that links an outside service to Claude, and this one brings context from Circleback into Claude. Its listing says that users can search and access meeting notes, transcripts, calendar events, emails, people, companies, and more, under the tagline "Search and access context from meetings". Notes, emails, calendar events and people are all on that list, so her preparation is covered. She opens the Circleback page in the Claude marketplace and selects "Add to Claude".